**The three tools of the reminder project**

The reminder project in the Claude Academy course "Claude with Google Cloud's Vertex AI" builds three custom tools that work together. "Get the current date time" returns the current date and time, "add duration to date time" adds a time period to a date and time, and "set a reminder" creates the reminder. The course implements them one at a time, beginning with the datetime tool to show how tool calling works and then building toward the more complex functionality.